**Shaping a text message for a session**

Text addressed to a session through the Anthropic PHP SDK is wrapped in layers. The words go in a block like `['type' => 'text', 'text' => 'Summarize the open issues']`. That block goes in a `content` list, the list goes in an event whose type is `user.message`, and the event goes in an `events` array. Pass the array, after the session's ID, to the beta method `$client->beta->sessions->events->send()`.

```php
$event = [
    'type' => 'user.message',
    'content' => [['type' => 'text', 'text' => 'Summarize the open issues']],
];

$client->beta->sessions->events->send($session->id, events: [$event]);
```